**The job must outlast the SDK's last retry**

Your build has been going for several minutes as an async tool call on the Claude Messages API, answered as running with its outcome due later. The API becomes overloaded or the connection fails, and the Anthropic SDK uses up its retries. To save the build, catch those two kinds of error and resend the request yourself, pausing between attempts and capping them, for as long as calls are running. This is an application-level retry loop, a pattern otherwise discouraged and accepted here since it preserves work in progress.